`gated_add_to_cart` in `shopping_agent/gates.py` enforces two caps in the anthropics/commerce-agents reference shopping agent, under a session lock. `max_quantity_per_item` caps a cart line after the write, and `max_cart_lines` caps the cart; both are set in `shopping_agent/config.py`. The lock is per process, so the `StorefrontBackend` cart methods enforce the caps as well. Eligibility, pricing and inventory are the backend's responsibility in both the shopping and merchant roles.